**Q: I keep my standing instructions in `~/.claude/CLAUDE.md`, and Cowork seems to ignore them now. Did I break something?**

Probably not; check how `allowedWorkspaceFolders` is set. Claude Desktop v18.19841.1 (2026-12-01) changed Cowork and Chat in third-party (3P) deployments: where `allowedWorkspaceFolders` lists the home folder or a folder above it, `~/.claude/CLAUDE.md` and `~/.claude/rules` don't load. If your deployment lists such a folder, both locations are skipped in Cowork and Chat.

For instructions that should apply to all Cowork tasks, open Settings in Claude Desktop and put them in Global instructions instead.